**Draining** marks a customer-owned bucket in Enterprise Frontier Safeguards (beta) that a workspace once used and that no workspace uses now. The status appears in the Claude Console for Amazon S3 and Google Cloud Storage buckets alike. While it shows, the customer must keep the bucket and must keep Anthropic's access to it. A failed Anthropic check does not change the label: the bucket stays **Draining**.